**Does self-hosted Claude Managed Agents scrub vault secrets from MCP tool results the way it scrubs agent identity tokens?**

It doesn't. The two are treated differently. When an MCP server simply repeats an agent identity token, the signed JWT that names the agent, your Managed Agents server replaces it with `[agent token removed]`. A secret stored in a vault gets no such removal: it stays in the tool result even if the MCP server echoes it unchanged.

Keep this in mind for an MCP server entry that uses `agent_token_header`, which sends a vault credential in `Authorization` and the token in `Agent-Identity-Token`. If a tool result repeated both values plainly, the token would be replaced and the vault secret would remain.